**One script for everyone, and a developer's status line that vanished**

Lena, an organization owner, wants a logging command to run after each tool use in all of her team's Claude Code sessions. Meanwhile, a developer complains that the custom status line and scripts from his project settings never run.

Two Claude for Government settings in the **Claude Code** category of the **Config** page apply. **Managed hooks** (default None) holds hooks that run in every member's Claude Code sessions, such as a command that writes an audit record after a tool use. **Member-added hooks** decides whether hooks and custom status lines from members' own or their projects' settings run as well, and it defaults to **Blocked**, which explains the developer's complaint. Managed hooks still run while it is blocked, and in Claude Desktop so do hooks inside plugins. During early access, the category appears once the agency has access.